Someone building a concert setlist archive finds the site name by cutting the address at `@` and `/`. A tester submits `https://other.test\@example.com`, the check sees `example.com`, and the browser goes to `other.test`.

A URL policy for the browser toolset, in beta in Anthropic's Python and TypeScript SDKs, should parse each URL the way the browser does instead of finding the hostname with a plain string split. A browser reads a backslash as a slash in a web URL, so Anthropic's example policy replaces `\` with `/` before parsing. Python then uses `urlsplit` and refuses the URL on `ValueError`, and TypeScript uses `URL.parse`. In both, the input already has a scheme added.

```python
try:
    parts = urlsplit(with_scheme.replace("\\", "/"))
except ValueError:
    return False
host = parts.hostname or ""
```

```typescript
const parsed = URL.parse(withScheme.replaceAll("\\", "/"));
```

The example isn't production grade.